# Rollout checklist: Claude Code plugin policy with a hosted marketplace

Use this list before deploying managed settings that limit Claude Code to a marketplace served from a URL. The allowlist key is `strictKnownMarketplaces`, which has managed scope only.

```json
{
  "strictKnownMarketplaces": [
    { "source": "url", "url": "https://plugins.example.com/marketplace.json" },
    { "source": "skills-dir" }
  ],
  "pluginTrustMessage": "All plugins from our marketplace are approved by IT"
}
```

- **Plugin sources are not relative paths.** A URL marketplace delivers only its `marketplace.json`, and Claude Code will not retrieve plugin files by relative path from that server. Give each plugin another source, for example an archive URL on the same host or elsewhere. If relative paths must stay, use a Git-based marketplace.
- **Authentication headers are in the right key.** The `url` entry needs its `url` field. When the server requires authenticated access, `headers` goes in the marketplace's `source` object under `extraKnownMarketplaces`.
- **`@skills-dir` plugins are accounted for.** Setting any allowlist, empty or not, stops Claude Code loading them from `~/.claude/skills/` and from a project's `.claude/skills/`. Keeping them takes the field-less `skills-dir` entry shown above and an unset `strictPluginOnlyCustomization`. That entry has meaning only here and in `blockedMarketplaces`.
- **claude.ai coverage is decided.** When the allowlist is set in the claude.ai admin console, claude.ai also enforces it for anyone in the organization who adds a marketplace from a git repository on claude.ai.
- **Versions are known.** `pluginTrustMessage` adds your text to the trust warning in the `/plugin` details pane. From Claude Code v2.1.339, it also appears after a successful `/plugin install` typed with `name@marketplace` or a git address.